**Q: If I install the Claude Security plugin for Claude Code, I get Mythos doing the scan, same as the hosted version, right?**

Not necessarily. Scans in hosted Claude Security, which is in beta on Enterprise plans, are powered by a Claude Mythos model, and users receive the findings without direct access to that model. The plugin for Claude Code is a separate feature built on the same technology, and it handles models differently: it uses whichever models are available in your Claude Code account.

So installing the plugin doesn't guarantee the same model as the hosted product. To know what a plugin scan can run on, look at the models your Claude Code account offers.